Choosing among Claude Haiku 4.5, Claude Sonnet 4.5 and Claude Opus 4.5 with Anthropic's detailed documentation in hand takes three links, because each model is documented individually. Haiku is described at https://www.anthropic.com/claude-haiku-4-5-system-card, Sonnet at https://www.anthropic.com/claude-sonnet-4-5-system-card and Opus at https://www.anthropic.com/claude-opus-4-5-system-card. These documents are named the Claude Haiku 4.5 System Card, the Claude Sonnet 4.5 System Card and the Claude Opus 4.5 System Card.